An instructional coach is reviewing how Claude handles a writing lesson that a teacher supplied as a web link. The linked page loaded without trouble, and the coach asks whether Claude may now go straight to building the tiered materials.

According to the English language arts (ELA) reference in Anthropic's `k12-lesson-differentiation` skill, it may not. The file states: "Fetching the lesson completes Step 1 only — it does NOT replace standards grounding." After the fetch, Claude is to continue to Step 2, "Ground in standards", which is defined in the skill's SKILL.md.

The reference gives a linked lesson no lighter treatment than an uploaded one. It calls skipping Step 2 after a URL fetch the same critical failure as skipping it for an uploaded lesson. The coach should therefore check that standards grounding took place, however the lesson arrived.